A franchise-scouting tool for coffee shop investors asks Claude to assess local chains. The developer currently makes the assessment come back as one paragraph, then splits it with regular expressions into four lists for the screen.

Constraining with examples, or giving Claude a sample of the wanted output, can carry both nesting and formatting hints. Anthropic's competitor template has a `<swot>` tag (strengths, weaknesses, opportunities, threats) with four child tags, each marked "- Bullet points":

```text
<swot>
  <strengths>- Bullet points</strengths>
  <weaknesses>- Bullet points</weaknesses>
  <opportunities>- Bullet points</opportunities>
  <threats>- Bullet points</threats>
</swot>
```

In Anthropic's example, Claude analyzed two companies, AcmeGiant and AcmeDataCo, and put a bulleted list in all four tags for each. The developer can place this block in the prompt after "Output following this example format:" and read each list from its own tag.